**`/brief` in Anthropic's Legal Productivity Plugin**

`/brief` is the legal team briefing command of Anthropic's Legal Productivity Plugin for in-house legal teams. It generates contextual briefings for legal work and has three modes:

```
/brief daily          # Morning brief of legal-relevant items
/brief topic [query]  # Research brief on a specific legal question
/brief incident       # Rapid brief on a developing situation
```

The `daily` mode serves the start of the day, the `topic` mode takes a query describing the legal question to research, and the `incident` mode is meant for a situation that is still unfolding.